**Q: We route requests between a Claude 4.7 model and an older one. Can a single set of image limits drive our coordinate conversion for both? I assume a mismatch would throw.**

A mismatch throws nothing. It shifts every coordinate silently. The conversion has to use the limits of the model that handled that request: 2576 px and 4784 visual tokens for Claude 4.7 and later models (high-resolution tier), or 1568 px and 1568 tokens for all other models (standard tier).

Take a 1920x1080 screenshot. A Claude 4.7 model processes it unresized, so a point at (364, 546) is already correct. Code that assumes the standard tier's 1456x819 would scale it to (480, 720), which is the wrong place. Record which model served each Claude API call and pick `max_edge` and `max_tokens` from it.